A karaoke venue's song recommender runs Claude Sonnet 4.6 with adaptive thinking. Every time Claude reasons, a summary of that reasoning arrives too, and the developer has written a filter that throws it away.

The `display` field inside `thinking` decides which text the thinking blocks hold. Its default is `"summarized"` on Claude Opus 4.6, Sonnet 4.6, Opus 4.5 and Haiku 4.5, so on these four models empty blocks must be requested explicitly:

```json
{
  "model": "claude-sonnet-4-6",
  "thinking": {"type": "adaptive", "display": "omitted"}
}
```

With `"omitted"`, the blocks come back empty, and a stream sends no thinking text, so the answer starts sooner. What Claude generates and what the venue is billed stay the same. Don't pair `display` with `"type": "disabled"`, since that returns a 400 error.